Enterprise Frontier Safeguards (EFS) became something that companies building products on Claude could offer their eligible customers, together with zero data retention (ZDR), on December 17, 2026. Anthropic announced this in the Claude changelog and said the offering was available that day in beta. The offer reaches only a company's eligible customers, and it was released as a beta.